Minutes after labeling a test spreadsheet and a test email, Ingrid, an IT analyst at a publisher, asks Claude to look for them. The spreadsheet's name appears, and so does the email's subject. She suspects the block is broken.

This is expected behavior for sensitivity label blocking in the Microsoft 365 connector, available on Claude Enterprise plans once an Owner or Primary Owner chooses Microsoft Purview labels to block. Search results leave out blocked items only when Microsoft's search index holds the label. Until then, a search can return a blocked file's name, or a blocked email's subject, sender, recipients, and date.

Folder lists behave differently by type. Mail folder lists leave out blocked email and email whose label the connector can't determine. SharePoint and OneDrive folder lists still show a blocked file's name, size, modified time, and link. Reading either blocked item is refused.